**What makes a good description for an Agent Skill?**

*Mine says "helps with docs." Good enough for Claude Code?*

No, that is too vague. A person told "your job is to help with docs" wouldn't know where to start, and Claude is in the same position. The `description` field in SKILL.md should be explicit and answer two questions:

1. What does the skill do?
2. When should Claude use it?

A version that covers both might read:

```yaml
description: Writes and updates README files for a project. Use when the user asks to create, revise or proofread a README.
```

The first sentence states the job, and the second names the situations that should trigger the skill.